**Pre-launch checklist for a multi-model Claude agent that replays thinking**

Use this list before shipping an agent on the Claude API that sends thinking blocks back and may change models. Preserved thinking checks each replayed block against the model reading it and against the conversation that precedes it.

- [ ] **One history for all models.** Each model gets the same `messages`, minus `role: "system"` messages only for a model that rejects them.
- [ ] **A written routing policy.** When a route produces `model_binding_mismatch` (the target model cannot read earlier thinking), the team has chosen either to pin the conversation to the producing model or to let the older model's turns proceed without the newer reasoning.
- [ ] **No thinking filter at the switch.** Search for filters on `type == "thinking"` in routing code. Dropping those blocks when the model changes edits the history and can be reported as `predecessor_missing`.
- [ ] **Shared `system` and `tools`.** If one model prefix-checks another's blocks, which means verifying that the earlier conversation is unchanged, then a separate fixed prompt or tool set for each model is a break. Both values match across those models.
- [ ] **MCP connector tested or pinned.** A tool list that shifts between requests is an edit for Claude Fable 5.2 blocks, though not for Claude Fable 5.1 or Claude Opus 5.5 blocks. Whichever model with preserved thinking you use, test the integration, or pin the server's tool list where that is supported.
- [ ] **Compaction support verified in the right place.** For on-demand compaction (beta `compact-2026-09-04`), the Models API's `capabilities.compaction`, read with the beta header, covers the feature itself. It does not confirm that thinking in kept turns stays valid. Check your model and platform in the Availability section of `https://platform.claude.com/docs/en/build-with-claude/compaction-thinking-blocks`.